**Can I narrow the chat project usage results to two people working in one project? How do multiple filters combine?**

Yes, with `filter[]` on the Claude API's Get Chat Project Usage endpoint (`GET /v1/organizations/analytics/apps/chat/projects`, for Claude Enterprise organizations with a `read:analytics` key). Each value has the form `dimension:value`, such as `filter[]=rbac_group_id:{id}`. Repeating the parameter within one dimension means OR, and repeating it across dimensions means AND. This query matches either user, but only in that project:

```
filter[]=user_id:{id1}&filter[]=user_id:{id2}&filter[]=project_id:{id}
```

Three dimensions are supported: `project_id`, `rbac_group_id` and `user_id`. Any other dimension returns a 400 error. A request can carry at most 100 `filter[]` entries.